An engineer at a travel-booking company has trained a few language models in-house. Her team now wants to add an outside vendor's models, and a colleague assumes this means retiring the homegrown ones or limiting the new models to paying customers.

Perplexity's setup, as Anthropic's customer story describes it, shows neither was necessary there. Perplexity, a conversational answer engine, used Amazon Bedrock, the AWS service it relies on as infrastructure for AI development, to serve Claude models. It did so on the free version of its search engine and on the paid version too. The Claude models ran alongside large language models (LLMs) that Perplexity had developed internally, so the vendor's models and the company's own were both part of the service.